**When finishing early matters more than the last few points**

Some agent workloads on Claude Platform can accept a slightly lower score in return for shorter runs. Anthropic's internal, directional tests found a way to make that exchange: run time fell by between 7% and 47%, at the price of a few points of score. The method is to state to the model that time is important and to display the elapsed time to it. This elapsed-time clock is classed as a tradeoff lever.